**Per-thread `usage.list_cost` and its limits**

`usage.list_cost` on a thread retrieval response in Claude Managed Agents (beta) prices that one thread's consumption at list rates. Two properties keep these values from summing exactly to the session's `list_cost`: each is rounded independently of the others, and none includes the session's running-time cost. The per-thread numbers are not what the cap is checked against, because budget enforcement goes by the session figure.